**I keep hearing that AI saves lawyers time on contracts, but I'd love a real number. How much did Spellbook cut, and what was the old cost?**

Anthropic's case study on Spellbook, a legal AI company that drafts and reviews contracts with Claude, puts the reduction at 10x: completing an agreement went from roughly 10 hours of lawyer work to about one. The earlier cost follows from the hourly rate. Before large language models, a single agreement could absorb 10 hours of a lawyer's time, and at a top firm where a partner bills $1,000 an hour, that made it a $10,000 document. The $10,000 figure describes that top-firm billing rate specifically.